The inventory-planner skill, one of the skills in Anthropic's small-business plugin, instructs Claude never to return a negative reorder quantity. The quantity comes from this subtraction, where `target` is the stock level the item should reach:

```
order_qty = target − stock_on_hand − units_on_order
```

A result below zero means the business already has enough of the item, counting both shelf stock and inbound units. Such an item goes on the no-action list rather than appearing with a negative order figure.